Walking up a trace from a call that the API ran leads to the turn span, not to the script. A script has no OpenTelemetry span in a Claude Managed Agents session with async tools, so it cannot be the parent. Instead, the call's span is nested as a child of the turn span in which the call runs, meaning the span for one period of the `running` status. This hierarchy applies to the Managed Agents beta, which uses the header `managed-agents-2026-04-01`.